A bookstore chain's C# service writes shelf blurbs through `AnthropicAwsClient`. To use a second key for the online shop, the developer copies the client with `WithOptions` and sets `ApiKey`. Requests keep going out with the first key.

Cloud platform clients in the C# SDK decide how to authenticate at the moment they are built, and most use the `Authorization` header for it. That covers the Bedrock, Bedrock Mantle, Foundry, Google Cloud and AWS clients, along with `AnthropicVertexClient`. The releases of these packages that depend on SDK v13 ignore an `ApiKey` or `AuthToken` supplied through `WithOptions`.

For another key on AWS, construct a new `AnthropicAwsClient` and put the key in `ApiKey` on its `AwsClientOptions`. The standard `AnthropicClient` differs: there, a credential passed through `WithOptions` does replace the existing one.